A reviewer on a car-wash loyalty app asks why the method that writes promotional texts with the Claude API has no `throws` clause. The developer wonders whether one was forgotten, and which type the scheduler should catch so that one failed text doesn't stop the whole run.

Nothing is missing from the signature. When a request fails, the Anthropic Java SDK throws an unchecked exception, meaning that Java forces callers neither to declare it nor to catch it. Each such exception is a subclass of `AnthropicException`, whether the cause is a connection failure or an error response from the API. That single class is therefore what the scheduler should catch:

```java
try {
    Message message = client.messages().create(params);
} catch (AnthropicException e) {
    // Record this customer as skipped and continue the run.
}
```

Since the compiler gives no reminder, the developer has to add this block deliberately.